Claude Tag plugin removal from Slack follows five steps. Bundles load plugins into Claude's sessions.

1. Delete the plugin from any list your pipeline sends, so it isn't added back.
2. List your Bundles and read their plugins.
3. Remove it from each Bundle holding it.
4. Use claude.ai for Bundles the API refuses to change.
5. In claude.ai, remove it from attachments that step 2 can miss: all of Slack, a workspace, or a channel where an admin or member added it.

Running sessions might keep it. The Claude Tag API is in beta, Claude Enterprise only.